`organization_id` on the Claude API's Get Plugin Version endpoint (Plugins API, Claude Enterprise organizations only) is restricted for most keys. Only a `read:org_audit` or `read:compliance_org_data` key created for all of a parent organization's linked organizations can use this query parameter to read a child organization. Any other key may pass nothing but its own organization's ID there. If it passes another organization, the endpoint returns a 404.